Naming the tension directly is a prompting technique for getting a tradeoff chart from Claude in a Claude.ai chat. The user states the competing pulls in the request itself, with a phrase such as "long shots for big money versus safer bets." That wording is what gets a chart in which the tradeoff is spatial, shown by where the points sit, with every dimension visible at once.